**Q: Our allowlist for MCP connector traffic has a single line, `160.79.104.0/21`, and I believed that was all of Anthropic's outbound space. Am I missing something?**

Yes, a second range. Anthropic's fixed outbound IPv4 addresses, the ones it uses to connect to your systems, are:

```text
160.79.104.0/21
153.61.208.0/20
```

The `/20` is made up of two smaller ranges, `153.61.208.0/21` and `153.61.216.0/21`. Your existing line covers neither, while one rule for `153.61.208.0/20` covers both.

This work is needed only where a firewall or IP allowlist restricts connections from Anthropic services such as MCP connectors, as yours does. A server with no such restriction needs no change. Every Anthropic customer shares these addresses, so keep another form of access control alongside the allowlist.